**Glossary: terms in Claude Enterprise spend limits**

These entries cover the vocabulary of the Spend Limits API, which Claude Enterprise organizations use to manage how much each member may spend.

**Effective spend limit.** The limit that actually applies to a member's spend, resolved from a hierarchy of scope levels. `GET /v1/organizations/spend_limits/effective` returns it for all current members, together with each member's `source` and period-to-date spend.

**Spend limit ID.** The identifier that `GET /v1/organizations/spend_limits/{spend_limit_id}` takes. This is the other read endpoint for spend limits, and the same path is used with `DELETE`.

**Inherited limit.** What a member receives when no per-user override exists. It comes from the member's group (if the organization uses group-based limits), the seat tier or the organization-wide default.

**Group limit.** A default applied to each member of a group separately. Every inheriting member is gated on their own spend, and no pooled budget is shared among them.

**Per-user override.** A limit pinned to one member regardless of what that member would otherwise inherit.

**Clearing an override.** Sending `DELETE /v1/organizations/spend_limits/{spend_limit_id}`. The member goes back to the inherited limit. When the group, the seat tier and the organization offer nothing to inherit, the member ends up with unlimited spend.

**`source`.** The field on a member's row that names the level the limit resolved from: `user` for an override, `rbac_group` for a group, `seat_tier` for a seat tier and `organization` for the default.

**Open set.** A list of values that code must not assume is complete. Scope types are an open set, so a program that meets a value other than those four should fall through rather than fail.